Staff at an accounting practice report that they can't install the company's own ledger tool in Claude Desktop, and that tools they installed earlier no longer update. IT manager Hollis recently pushed a setting meant to stop people from browsing for add-ons.

He set the device key `isDesktopExtensionDirectoryEnabled` to `false`. A device key is a setting that a device management tool installs on a computer, and this one concerns the directory from which members install desktop extensions (local MCP servers). At `false`, members can't install from the directory, and that includes extensions the organization uploaded. Extensions they installed from it stop getting updates.

One route stays open: while the organization's desktop extension allowlist is off, members can still install an `.mcpb` file they have. For the ledger tool to be installable from the directory, Hollis must not leave this key at `false`.